**New to agent design. Our product has a "power mode" switch, and while it's on, Claude shouldn't need permission for each multiagent workflow. How do I communicate that?**

Think of three kinds of mid-conversation system message, each a `role: "system"` entry appended to `messages` in the Claude Messages API on a supported model such as `claude-opus-5-6`. The first goes out when the mode turns on and grants standing consent to the expensive capability, here launching multiagent workflows automatically. The second is a short refresher that you send every several turns while the mode lasts. The third is an exit notice when the mode is turned off. Because these are appended rather than written into the top-level `system` field, the consent carries operator priority and the cached prefix stays valid.